Which settings are actually in force for each organization, and which users, roles, and groups exist across every linked organization? A Claude Enterprise customer can answer both questions programmatically. It can also retrieve the chats, files, and projects in its claude.ai organizations, along with sessions from Claude Science, Claude for Microsoft 365, Claude Code, Cowork, Claude Tag, Claude in Chrome, the new projects experience, and the Claude add-ins for Google Docs, Google Sheets, and Google Slides. All of it comes through the Compliance API, which adds this coverage to the Activity Feed for Claude Enterprise organizations.